**Reading "not found" from the Claude API in Terraform runs**

"Not found" has a second meaning for service accounts, workspace service accounts and federation resources in the Anthropic Terraform provider: insufficient permission. The Claude API returns it to a federation profile or login without `org:admin`, and to an `org:admin` login whose person has stopped being an organization admin. API keys receive an explicit refusal. For resources that Terraform already manages, `terraform plan`, `terraform apply` and `terraform destroy` stop with an error such as "Cannot tell whether the resource exists", and the resources stay in state.